**I was on the Pro plan when Claude's file creation launched in September 2025, and I remember getting it on day one. Am I remembering that right?**

Probably not. When Anthropic launched Claude's file creation feature on September 9, 2025, it came out as a preview for users on the Max, Team and Enterprise plans. Pro users were told they would get access in the coming weeks, so they were not part of the initial preview. An editor's note on the announcement adds that any mention of Max in the post from before October 30, 2026 includes what are now the Max and Ultra plans.